**Q: When `/seo-audit` in Anthropic's Marketing plugin sizes up a keyword opportunity, what does it look at?**

The `/seo-audit` skill in the Marketing plugin of anthropics/knowledge-work-plugins has Claude assess each opportunity along several lines. Primary keywords are high-intent terms tied directly to your product or service, while secondary keywords are supporting terms and variations. Search volume signals rate relative demand as high, medium or low, based on available data. Keyword difficulty rates how competitive a term is: easy, moderate or hard.

It also looks for long-tail opportunities, which are specific, lower-competition phrases with clear intent, and question-based keywords, the "how to", "what is" and "why does" queries that mirror People Also Ask results. Each keyword gets an intent classification as well.